**Q: When a workload gets a token through a federation rule, what identity does that token act as? I'd like to read that from Terraform.**

The `target` attribute tells you. In the `anthropic_federation_rules` data source of the Anthropic Terraform provider, `target` describes what each rule targets. Tokens minted via a rule whose target `type` is `service_account` act as that service account, and the attribute's description advises checking `type` before reading the other fields.

The nested `target.service_account` object has two Strings. `service_account_id` is the tagged ID of the service account to mint tokens for. `service_account_name` is that service account's display name at read time, and it is ignored on writes. Within this data source, both fields are read-only.